**Picking up yesterday's conversation on the server**

Mei, a data engineer whose company runs Claude through Amazon Bedrock, wants to continue a conversation saved on the team's Linux server. She types `/resume` in Claude Desktop and can't bring it back, although this worked before IT changed how Claude's programs are installed.

IT set `sshHostProgramsPreinstalled` to `true`. With that key, Claude Desktop's SSH remote sessions run the remote server and Claude Code from `/usr/libexec/claude-desktop-ssh`, a folder that root owns, rather than from each user's home directory. One effect applies to Amazon Bedrock: users can't resume a session that is saved on the host with `/resume`.

Administrators on Bedrock should plan for this and tell users before turning on the key, which requires Claude Desktop 6.6395.0 or later (6.6395.1 or later on a Mac).